Saoirse joined a team whose repository already blocks a secrets file from Claude Code's sandboxed commands. She wants to block her personal PostgreSQL password file too. Fearing that her list would replace the team's, she starts pasting their entries into her own settings.

The copying is unnecessary. For `sandbox.credentials.files`, Claude Code merges the arrays from every settings scope that the session loads, so her user entry joins the project's `deny` entries. In `~/.claude/settings.json` she needs only her own line:

```json
{
  "sandbox": {
    "credentials": {
      "files": [{ "path": "~/.pgpass", "mode": "deny" }]
    }
  }
}
```

There is no new path syntax to learn either, because these paths take the same prefixes as the `sandbox.filesystem.*` settings. One limit on merging applies: Claude Code drops `mask` entries found in project or local settings files.